# Technology intake form: MCP tunnels on Claude Platform

**Feature under review.** MCP tunnels on Claude Platform, which connect a workspace to Model Context Protocol (MCP) servers in a private network.

**Which products can use it?** Claude Managed Agents and the Messages API. People working in claude.ai are not covered. They need a separate MCP tunnel in Claude Enterprise, which has network requirements and a security model of its own and should get its own form.

**Release stage.** Research preview on the Claude API. Access is requested at https://claude.com/form/mcp-tunnels.

**Service commitments.** None. The feature is provided "as-is", with no promise of uptime, support or continuity, and Anthropic may change or discontinue it at any time.

**Third parties.** Cloudflare supplies the network transport and makes no availability commitment for it.

**What can the third party see?** Connection metadata reaches Cloudflare. Request and response payloads do not become readable to it, because an inner TLS session from Anthropic's back end terminates at a proxy inside the customer's network, using a certificate that the customer alone holds.

**Zero data retention (ZDR).** Not eligible.

**Supported models, by family.**

| Family | Model IDs |
| --- | --- |
| Fable | `claude-fable-5-2`, `claude-fable-5-1`, `claude-fable-5` |
| Mythos | `claude-mythos-5-2`, `claude-mythos-5-1`, `claude-mythos-5`, `claude-mythos-preview` |
| Opus | `claude-opus-5-6`, `claude-opus-5-5`, `claude-opus-5`, `claude-opus-4-8`, `claude-opus-4-7`, `claude-opus-4-6`, `claude-opus-4-5-20251101` |
| Sonnet | `claude-sonnet-5-6`, `claude-sonnet-5-5`, `claude-sonnet-5`, `claude-sonnet-4-6` |
| Haiku | `claude-haiku-5-5`, `claude-haiku-4-5-20251001` |

**Reviewer's note.** Plans that rely on this tunnel should account for two separate parties, Anthropic and Cloudflare, neither of which commits to availability during the preview.